**The `env` option of `query()` and `ENABLE_TOOL_SEARCH`**

In the Claude Agent SDK, the `env` option on `query()` is where you set `ENABLE_TOOL_SEARCH`, the variable that controls on-demand tool loading. The option behaves differently by language. In TypeScript, `env` replaces the subprocess environment, so spread `...process.env` to keep inherited variables:

```typescript
env: {
  ...process.env,
  ENABLE_TOOL_SEARCH: "auto:5"
}
```

In Python, `env` is merged on top of the inherited environment, so the one variable is enough:

```python
env={"ENABLE_TOOL_SEARCH": "auto:5"}
```